Anthropic's directory is one of two places that make a Claude Code mod available to anyone; you submit the plugin to it, and it accepts a mod only from a Verified organization. The other route is your own plugin marketplace: make the repository behind it public, and the mod is open to everyone.